# Questions about which blocks Claude prompt caching accepts

Prompt caching in the Claude Messages API stores a prefix of the request for reuse. Blocks are cached either automatically, through a top-level `cache_control` field, or explicitly, through `cache_control` on a block.

**Is caching limited to the system prompt?**
No. It covers tool definitions in `tools`, content blocks in the `system` array, and text blocks from both users and the assistant. Tool use and tool result blocks in user and assistant turns are also cacheable.

**Can images and documents be cached?**
Yes, as content blocks in user turns. Adding or removing an image anywhere in the prompt invalidates the messages cache, though the tools and system caches remain valid.

**Does forcing a different tool throw away cached tool definitions?**
It does not. A change to the `tool_choice` parameter affects only message blocks.

**Can I cache a thinking block by marking it?**
Thinking blocks, which contain Claude's reasoning, cannot be cached directly with `cache_control`. They can be cached alongside other content once they are part of a previous assistant turn.

**Are cached thinking blocks left out of the token count?**
No. When they are read from the cache, they count as input tokens.

**How do citations fit in?**
Citations are sub-content blocks nested within a top-level block, and such blocks cannot be cached on their own. Cache the top-level block. For citations, the useful target is the document content block that supplies the cited material.

**Can an empty text block be cached?**
It cannot. Put the marker on a cacheable block that has content.